An agent whose tools take real time to respond will see waits missing from benchmarks with instant tools, and an agent built on Claude Code, the Agent SDK or another framework has its own latency levers to consider. A different model generation may also differ in output speed, thinking and settings such as fast mode. Keep these limits in mind before reusing numbers measured on a synthetic workload, mainly with 5.5 models and the Messages API, in the November 2, 2026 Claude Cookbook on latency optimization.